**What does "package managers only" actually let Claude reach?**

"Allow network egress to package managers only" is one of the network options that Team and Enterprise owners can select for Claude's code execution and file creation feature. Under it, Claude can connect to approved package managers, such as npm, PyPI and GitHub among others, to install the software packages a task needs. It is a middle setting that balances functionality with security: Claude isn't confined to pre-installed packages, yet it doesn't get the wider internet. The trade-off is that some advanced features may be limited. Owners set it in Organization settings > Capabilities.